**Which cloud providers' terminal sessions got Code Mode**

Developers who run Claude Code in a terminal through Microsoft Foundry, Claude Platform on AWS, Amazon Bedrock or Google Cloud's Agent Platform received a new capability on November 23, 2026. That day's release, version 2.1.331, extended support on those platforms to Code Mode, the mode that has script variables and a tool search. The addition was announced for terminal sessions.